**We'd like images Claude generates in its sandbox to carry some proof of origin. Is there a flag or header to turn that on?**

There is nothing to turn on. On the Claude API, supported image, video, and audio files that Claude produces in the code execution sandbox come with C2PA Content Credentials when you download them through the Files API. A Content Credential is a cryptographically signed manifest stored in the file's metadata. Your request stays the same, and so does the code that handles the response: read the `file_id` from the tool result and download the file as usual. The signing covers supported media formats such as PNG, MP4, and WAV.